For years Dana, a renewals manager, has kept a spreadsheet that turns red only when a customer's logins drop. By then the decision to leave has often been made, and she wants an example of an agent reasoning from earlier warnings.

The account-intelligence breakout in Anthropic's Agent SDK workshop includes a sample sales playbook, `kb-churn-signals`, built on that idea. It lists executive sponsor departure as the #1 leading indicator of churn, regardless of usage metrics, and explains why: "Usage is a lagging indicator. Sponsor departure is a leading one." A leading indicator appears before the trouble does, while a lagging one trails it.

The playbook's instruction is direct: "Immediately identify and cultivate a new champion before the renewal conversation. Do NOT wait for usage to decline." In the breakout, an agent that finds this playbook applies it to account A-2201.